Bytes, text, or lines are the choices for taking in an HTTP response body piece by piece with the Anthropic Python SDK. After a call through `.with_streaming_response`, they correspond to `.iter_bytes()`, `.iter_text()`, and `.iter_lines()`. Sync code writes `for line in response.iter_lines():`. Async code swaps in `async for`, as shown here with an `AsyncAnthropic` client.

```python
async def main() -> None:
    async with client.messages.with_streaming_response.create(
        max_tokens=1024,
        messages=[{"role": "user", "content": "Hello, Claude"}],
        model="claude-opus-5-6",
    ) as response:
        async for line in response.iter_lines():
            print(line)
```